Stopping a Zoom Smart Summary at a later moment depends on a pointer saved when the summary began. In the Zoom plugin's example for the Zoom Meeting SDK for Windows, part of Anthropic's knowledge-work-plugins repository, `onSmartSummaryStateStarted` delivers an `IMeetingStopSmartSummaryHandler*` and forwards it to `OnSummaryStarted`, which keeps it in `m_stopHandler`. When the app wants the summary to end, the saved handler is checked for null, `StopSmartSummary()` is called on it if it exists, and the pointer is set back to `nullptr`. The method that does this is `StopSummary()`.

```cpp
void OnSummaryStarted(IMeetingStopSmartSummaryHandler* handler) {
    m_stopHandler = handler;
    // Update UI - summary is recording
}
```